Project memory in Claude Code Projects (public beta) is a set of notes Claude keeps about a project, such as requirements, decisions, and pitfalls, stored as files. To add or remove a note, ask Claude to remember or forget it, either in the project conversation or in any cloud thread. **Project settings > Memory** lets you read the files and delete any of them except `MEMORY.md`. Project memory is separate from the auto memory of your local Claude Code sessions.